**I thought Claude Code only pulled the submodules a plugin uses, but our huge build-only submodule gets fetched too. The plugin is at the top level of the marketplace repo.**

The top-level placement explains it. In Claude Code v2.1.295 or later, a plugin at the marketplace root, the directory that contains `.claude-plugin/`, is handled all at once: as soon as one of the plugin's files refers to a path inside any git submodule, Claude Code fetches every submodule in the repository, including the one only your build uses.

Move the plugin into a subdirectory. Claude Code then fetches the submodules inside the plugin's directory and a submodule that contains it. Place what the plugin needs inside that directory and leave the large build submodule outside.